**Q: We use Claude Tag and our on-call engineers keep pasting Datadog graphs into threads. If we hook Datadog up, what can Claude actually do, and whose login does it use?**

Once an admin connects Datadog to Claude Tag, Claude can query your metrics, logs, and monitors while it helps debug a problem. That works in any channel where the Datadog connector is turned on. Claude doesn't borrow the login of the engineer who asked the question, or anyone else's personal access. It connects to Datadog with a credential of its own, which you create under a service account in Datadog and enter in the connector form.